**Workspaces are live. What needs regular attention now?**

*Setup is finished and teams are building on the Claude API. I've run other cloud accounts, so I know things drift. What are the recurring chores on Claude Platform?*

Three habits cover it.

**Limits.** Configure spend limits and rate limits for each workspace. They prevent unexpected costs and keep resources fairly distributed. A workspace with no limits set matches the organization's limits.

**Access.** Review workspace membership periodically so that only the appropriate users remain.

**Consumption.** Track usage at the workspace level with the Usage and Cost Analytics API. In the Python SDK, `client.beta.organization.analytics.usage.list(...)` with `group_by=["workspace_id"]` breaks usage down by workspace.